**The listener-creator skill in the Email Agent Demo**

Anthropic's claude-agent-sdk-demos repository on GitHub contains the Email Agent Demo, a demonstration email client powered by Claude. Anthropic intends it for local development only and says it should not be deployed to production or used at scale. One of its skills, listener-creator, is defined in `email-agent/agent/.claude/skills/listener-creator/SKILL.md`. The skill produces event-driven email listeners, which are TypeScript files that watch email events and run custom logic when their conditions are met.

The skill applies to five kinds of request. A user may want to be told about particular emails ("notify me when boss sends urgent emails"), or to have some mail handled automatically ("auto-archive newsletters"). Other users want a pattern monitored, such as package tracking emails, or an action run on a schedule, such as a daily email summary at 9am. The fifth case is a custom email workflow.

Each listener lives in `agent/custom_scripts/listeners/` and exports two things. The first is a `config` object, which states the event type and holds metadata. The second is a `handler` function, which filters incoming events and processes those that match. To act, the handler calls methods on `ListenerContext`, the object that offers operations such as notifying, archiving and starring. Listeners that are enabled are loaded by the system automatically and are executed whenever a matching event occurs.

The skill's frontmatter, the metadata block at the top of its file, names four allowed tools:

```yaml
allowed-tools: Write, Edit, Read, Glob
```